**On-call runbook: inspecting a self-hosted Managed Agents work queue with `ant`**

*Applies to:* self-hosted Managed Agents environments (beta), operated through the Anthropic CLI, `ant`.

**Commands involved**

Two command groups drive and monitor the work queue of a self-hosted environment:

- `ant beta:worker`, with the actions `poll` and `run`
- `ant beta:environments:work`, with the actions `stats` and `stop`

**Procedure**

1. Check the flags before running an unfamiliar action. Appending `--help` to any subcommand prints its flags, and plain `ant --help` lists the resources.

   ```sh
   ant beta:environments:work stats --help
   ant beta:environments:work stop --help
   ant beta:worker poll --help
   ant beta:worker run --help
   ```

2. Leave the `anthropic-beta` header alone. Environments sit under the `beta:` prefix together with agents, sessions, deployments, vaults and memory stores, and `ant` attaches the correct header automatically. The `--beta <header>` flag exists for overriding it; if a saved command contains that flag, confirm that the override is deliberate.

3. If a command behaves unexpectedly, rerun it with the global `--debug` flag. The HTTP requests and responses go to stderr.

**Handling debug output**

Do not paste `--debug` output into the incident channel unread. `ant` hides only a fixed set of request headers, namely `Authorization`, `X-Api-Key`, `Cookie` and a few others. Bodies in both directions print completely, including any prompts, uploaded files and vault secrets they carry. Response headers print completely too, as do request headers outside the fixed set, such as a token supplied through `ANTHROPIC_CUSTOM_HEADERS`.